Yusuf administers office desktops and is asked whether a vulnerable utility could be triggered just by someone double-clicking a download. The program's code cannot tell him, and he wants a report that admits this. In the Claude Cookbook recipe "The vulnerability detection agent" (April 22, 2026; Python Claude Agent SDK, `claude-opus-4-7`), the agent handled that question openly. Threat T9 in its refined sample threat model covers the demo CLI `canary` being, or becoming, the registered handler for a file extension or MIME type, so that a double-click invokes it automatically. The impact was rated critical, because "run this binary on this file" becomes "open the attachment". The likelihood was marked unknown without deployment configuration and flagged for the owner, who must check whether any installer or desktop entry registers `canary`.